The Admin API can create the workspace that has Enterprise Frontier Safeguards (EFS) on, and so can the Claude Console. For a company offering EFS on Claude Platform, two cases call for the Console. In the first, the company needs a user profile approved for its whole application, and the Console can request that approval. In the second, the Admin API request comes back with `baa_confirmation_required`.